Some answers in a podcast show-notes generator end abruptly, and the developer cannot tell why. Her code saves only the text that Claude returns and throws away the rest of the response. She also estimates token use from the length of that text.

The discarded fields hold what she is missing. A response from the Claude API's Create a Message endpoint includes a stop reason, which says why generation ended. It also includes a `usage` object, which reports token counts, among them cache token counts and thinking token counts. Storing both next to the text replaces her guesswork with reported values.

The endpoint's reference, `https://platform.claude.com/docs/en/api/messages/create.md`, lists the response fields, the `usage` object and the stop reasons. It also lists the streaming event types, which she will need if the generator later streams its output.